**The enterprise lifecycle of an Agent Skill on Claude Platform**

An Agent Skill packages instructions and resources for Claude in a directory with a `SKILL.md` file. Enterprises manage each Skill through six steps: plan, create and review, test, deploy, monitor, and iterate or deprecate.

Planning begins with the work itself. Teams look for workflows that are repetitive, prone to error or dependent on specialized knowledge. They map those workflows to organizational roles and decide which ones are candidates for Skills.

During creation and review, the author follows authoring best practices, and the organization requires two things before approval: a security review that uses the review checklist, and an evaluation suite. The reviewer should be someone other than the author.

Testing evaluates the Skill alone and alongside existing Skills. Deployment follows: the Skill is uploaded through the Skills API, which gives workspace-wide access, and its purpose, owner and version go into an internal registry.

Monitoring continues after launch. The organization tracks usage patterns, collects feedback from users and reruns evaluations periodically. Workflows and models evolve, and repeated evaluation detects the resulting drift or regressions.

The last step determines what happens next. A change in the workflow or a decline in evaluation scores calls for an update, and the new version is promoted only once the full evaluation suite passes. A Skill is deprecated when its evaluations consistently fail or when the workflow that it supports is retired.